**The local terminal dialog during permission relay**

The local terminal dialog in Claude Code stays open for the whole time a channel is relaying a tool approval prompt to a remote user. A channel is an MCP server that bridges the session to an outside system, and the feature is in research preview. If a person at the terminal answers before the remote verdict arrives, Claude Code applies the terminal answer and drops the pending remote request.